**I assumed nobody except me could add my Claude Code Discord bot to a server, since I created it. Is that true out of the box?**

No, not by default. The **Public Bot** toggle, on the Bot tab of the Discord Developer Portal, controls who can add the bot to new servers, and it starts switched on. Turn it off, and your own account becomes the only one that can install the bot. For the Claude Code Discord plugin this toggle is the first access gate. Discord enforces it, not the plugin's process. It matters because Discord allows DMs only between accounts that share a server, so the places where the bot is installed determine who can message it.